A head of performance marketing at a meal-kit company used to run two campaigns a quarter. Now he runs many more, and each one calls for additional ads and alternate versions. He wonders whether a generation tool can keep up as the requests pile higher.

Higgsfield AI, an AI creative production platform available on the Claude Marketplace, answers this with dedicated GPU capacity. A GPU is a graphics processing unit, a type of computing hardware. Under the heading "Scale your production," Higgsfield's listing says this dedicated capacity supports growing content demands and gives a team room to produce more ads and creative variations across campaigns. For the marketing head, dedicated GPU capacity is the part of the offering tied to volume: it is what the listing points to when a team's output has to grow across several campaigns.